**`tool_result` blocks for the browser use tool**

A `tool_result` block answers one `tool_use` block from the Claude API's browser use tool (`browser_toolset_20260801`). Your application puts one result per call into a new `user` message. The `tool_use_id` matches the result to its call, and the result echoes the call's `toolset_name`. Every call needs an answer; otherwise the API rejects the next request.

```json
{
  "role": "user",
  "content": [
    {
      "type": "tool_result",
      "tool_use_id": "toolu_01D7FLrfh4GYq7yT1ULFeyMV",
      "toolset_name": "browser",
      "content": "Clicked element ref_3."
    }
  ]
}
```